Can Claude's reasoning between tool calls be used with zero data retention? On Claude Platform it is eligible, subject to one caveat, which is that Covered Models come with restrictions. Zero data retention is usually shortened to ZDR, and the between-call reasoning that holds this eligibility goes by the feature name interleaved thinking.